**Pointing Claude Tag at a specific Slack channel**

Values such as `C0456EFGH` and `T0123ABCD` are identifiers that Slack assigns: the first names a channel (the prefix is `C` or `G`) and the second names the workspace containing it (the prefix is `T`). To set a channel up for Claude Tag with the Claude API's beta Set Up Slack Channel endpoint, a caller supplies both, at a minimum of 2 and a maximum of 32 characters each, and the organization must own that workspace. They go in `channel_id` and `workspace_id` inside the body's `slack` object.

```json
{"slack": {"workspace_id": "T0123ABCD", "channel_id": "C0456EFGH"}}
```